To stop Claude from treating a successful edit as proof that a UI change is finished, the Claude Code team's June 30, 2026 loops article offers a sample skill. Claude must start the dev server and open the edited page, interact with the change and take before/after screenshots, confirm zero new console errors or warnings, then run a performance trace and audit Core Web Vitals with the Chrome Devtools MCP. A failed step means fixing the issue and restarting at step 1, never returning partially verified work. The skill's header names it:

```
name: verify-frontend-change 
description: Verify any UI change end-to-end before declaring it done. 
```